**`stop_reason` of `tool_use` in the Claude API**

A `stop_reason` of `tool_use` in a Claude API response means that Claude has decided to use a tool. The application then continues the conversation in three steps:

1. Extract the tool name and input from Claude's request.
2. Run the tool code client-side.
3. Send a `tool_result` content block back to Claude.

These steps come from the evaluation data of the Claude Cookbook guide "Retrieval augmented generation," published July 2, 2024.